`client.Messages.Batches.New` creates a batch in the Claude Message Batches API from the Anthropic Go SDK. It accepts an `anthropic.MessageBatchNewParams` whose `Requests` slice holds the individual requests, each with a `CustomID` and `Params`. The batch that it returns exposes `ID` and `ProcessingStatus`.

```go
batch, err := client.Messages.Batches.New(ctx, anthropic.MessageBatchNewParams{
    Requests: []anthropic.MessageBatchNewParamsRequest{
        {
            CustomID: "request-1",
            Params: anthropic.MessageBatchNewParamsRequestParams{
                Model:     "claude-opus-5-6",
                MaxTokens: 16000,
                Messages: []anthropic.MessageParam{
                    anthropic.NewUserMessage(anthropic.NewTextBlock("Summarize climate change impacts")),
                },
            },
        },
    },
})
if err != nil {
    log.Fatal(err)
}
fmt.Println(batch.ID, batch.ProcessingStatus)
```